**Worked Example: Maintaining a Call Pickup Group in Zoom Phone**

A developer is asked to script the life cycle of a call pickup group with the Zoom Phone API. She uses the Phone endpoint inventory from the partner-built Zoom plugin (anthropics/knowledge-work-plugins), where the Group Call Pickup tag holds eight operations whose IDs abbreviate the tag name as GCP.

She starts by listing the existing group call pickup objects with GET `/phone/group_call_pickup` (`listGCP`) and adds a new one with POST on the same path (`addGCP`). To read the group by ID she calls GET `/phone/group_call_pickup/{groupId}` (`GetGCP`). PATCH on that path updates the group's information (`updateGCP`), and DELETE removes the object (`deleteGCP`).

Membership has its own paths:

```
GET    /phone/group_call_pickup/{groupId}/members
POST   /phone/group_call_pickup/{groupId}/members
DELETE /phone/group_call_pickup/{groupId}/members/{extensionId}
```

The POST call adds members to the group (`addGCPMembers`), and the GET call lists them (`listGCPMembers`). For a removal she uses the DELETE call (`removeGCPMembers`), whose path ends in an `extensionId`.

While searching the inventory for "group", she also finds a tag named Groups, which sits under the different path `/phone/groups` and has three operations. GET `/phone/groups/{groupId}/policies/{policyType}` returns group policy details (`GetGroupPolicyDetails`), PATCH on that path updates the group policy (`updateGroupPolicy`), and GET `/phone/groups/{groupId}/settings` returns group phone settings (`getGroupPhoneSettings`). Both tags name their path parameter `groupId`, but the call pickup operations all appear under `/phone/group_call_pickup`.